A treasury analyst at a gaming company knows that a colleague may have touched the same invoice that morning. Before linking a customer's on-chain payment to it, he wants the proposed change to reflect what the records say now, not what they said earlier.

The `tres-invoice-bill-matching` skill in the TRES Finance plugin for Claude Code has a ground rule called "Read before write." It tells Claude always to fetch the current state of three things before showing a change summary: the transaction, the invoice or bill, and the payment account. The skill gives its reasoning in one line: "Surprises are worse than slow." The extra lookups take time, and the skill accepts that cost so the summary the analyst reviews is built from freshly fetched records.